The figures block is a required part of the evidence appendix in the `inspection-to-capa` skill of Claude for Manufacturing. Every measurement, control limit, ratio and count that the chain states is printed from the computation and listed with it, and the prose quotes the block. The rule exists so that the chain's two member skills, `ncr-writeup` and `root-cause-capa`, do not reach two different multiples of the same limit when doing the same arithmetic.